Fit with what students are meant to learn and fit with how the instructor prefers to teach are two separate tests for a teaching approach. Instructors on Claude Academy are asked to consider both, weighing approaches against their learning objectives and then against their personal style and preferences. The prompts come from the reflection in the Description-Discernment loop lesson of the Teaching AI Fluency course.